**Why strip code fences if the prompt already forbids them?**

*The report prompt in the Claude Cookbook vulnerability detection agent says JSON only, no fences. Can't I just call `json.loads` on the reply?*

The Python Claude Agent SDK tutorial (April 22, 2026) parses defensively anyway. Here `report_json` is the report agent's reply text:

````python
raw = report_json.strip()
if raw.startswith("```"):
    raw = raw.split("\n", 1)[1].rsplit("```", 1)[0]
try:
    report = json.loads(raw)
except json.JSONDecodeError as e:
    print(f"[report agent did not return clean JSON: {e}]\n")
    print(raw)
else:
    print(json.dumps(report, indent=2))
````

It trims whitespace, then drops the opening fence line and the closing fence if the reply starts with one. A parse failure prints the error and the raw output so you can inspect them. This confirms only that the text parses; production code should also validate with `jsonschema` and retry on failure.